A small-firm litigator believes his client was lied to when buying a business, and he is comparing how Delaware, California and New York frame the claim. The civil mode of the claim-chart skill, in the litigation-legal plugin of Anthropic's claude-for-legal GitHub repository, sets out each state's version of fraud.

The skill describes the baseline as 9 elements, often condensed to 5. For Delaware it lists 5 elements per *Stephenson v. Capano Dev.*, 462 A.2d 1069 (Del. 1983). For California it uses the CACI 1900 pattern-instruction formulation, which has 5 elements with reliance being "justifiable." New York differs in two ways according to the skill: the claim must be pleaded with particularity under CPLR 3016(b), and scienter is a distinct element. If he proceeds in New York, his chart should carry scienter as its own row and he should check the complaint's particularity.